**Two clients, one denial, and a tool that executes anyway**

Two clients watch the same Claude Managed Agents (beta) session. One denies a custom tool call while the other's user is still deciding, so the call closes. When that user then approves, a simple handler sends the confirmation and runs the tool regardless, since it never checks whether the call remains open. An interrupt during approval leads to the same outcome. Such a handler also ignores confirmation requests from built-in and MCP tools and doesn't recover from a lost stream or a restart. These are the weaknesses of a basic loop that answers only `agent.custom_tool_use` events by `evaluated_permission`.